Two turns into testing a language-practice app, its developer is puzzled. The Python backend uses the Claude API's message threads (beta), which hold a conversation on the server so that each turn sends only new messages. Every request asks for caching, yet the brief greetings exchanged so far have not been cached.

The setup is correct. A top-level `cache_control` on each request of the thread asks for prompt caching on every turn:

```python
second = client.beta.messages.create(
    model="claude-opus-5-6",
    max_tokens=1024,
    cache_control={"type": "ephemeral"},
    messages=[{"role": "user", "content": "Ask me another question in Spanish."}],
    thread={"type": "continue", "previous_message_id": first.id},
    betas=["message-threads-2026-08-12"],
)
```

Here `first` is the response to the create request. Caching starts only once the prompt reaches the minimum cacheable length. What counts toward that length is the full conversation together with `system` and `tools`, so a short lesson with a short system prompt caches nothing until it grows.